Claude Haiku 5.5 (`claude-haiku-5-5`) is built for work that runs at high volume and where cost matters. Anthropic gives four examples of such work: writing summaries, classification, database queries and subagent tasks, meaning pieces of a larger job that a main agent hands off to a helper agent. The list is illustrative, since Anthropic introduces it with "such as."